Round after round of prompt tuning is planned for a crossword-clue generator built on Claude, and its author wants to watch clue length and response time as she goes. Her plan is to copy those figures into her own notes after every run.

An eval made with `/claude-api build-eval` already surfaces them. During the grading step she picks the side-channel metrics that matter, meaning per-case measurements recorded alongside output quality. Picking output length and latency saves them as `perf_fields` in `_state.json`. Those fields then show as columns in two places: the full viewer of the eval report, and the status table of hillclimb, which is used to improve an app against its eval over several rounds.

A metric she doesn't pick appears as a column in neither place, so the two she wants to watch belong in her selection.